**Agent loop on the Claude API: just pick the model with the lowest list price?**

Not on list price alone. The price per token is only one input to what a finished task costs. A Claude model with a higher sticker price can come out cheaper if it finishes the job in fewer turns. The lower-priced model, when it fails, charges you three times over: its tokens are billed, the retry is billed, and the failure costs whatever it costs downstream. Compare candidates by cost per completed task, with quality read alongside. Model choice is also a tradeoff lever, one that exchanges cost for intelligence, so change it only after quality-neutral savings such as prompt caching are in place.